`best_description` is the value in the JSON that `scripts.run_loop` returns when it finishes optimizing a skill's description. The script belongs to the skill-creator skill in Anthropic's claude-plugins-official GitHub repository, and it scores candidate descriptions on both a train portion and a held-out test portion of the eval queries. It selects `best_description` by test score rather than train score to avoid overfitting. On completion it also opens an HTML report in the browser showing the results per iteration.